**Q: Just confirming before I connect our custodian: this estate skill can't touch account registrations or beneficiaries, correct?**

Correct, those changes are out of scope. The estate-and-tax-brief skill in Anthropic's Claude for Financial Advisors plugin tells Claude never to retitle an account or change a beneficiary designation. It reads titling and beneficiaries in order to compare them with the household's estate plan, and any fix happens through the advisor's normal custodian/CRM workflow. The skill performs one kind of write only: creating follow-up tasks in the CRM, in its Step 8, and only those tasks the advisor has approved after seeing the draft list.